# Motherboard and its connector for Claude

Motherboard is a service knowledge platform built for field service teams, specifically teams that maintain complex equipment and robotic fleets. It appears as a connector in Claude's marketplace on claude.com, where a user can add it to Claude.

The connector's purpose is to let people ask Claude about their own operation. Once connected, Claude gets read-only access to the company's Motherboard workspace, and its answers draw on that company's service tickets, equipment records, SOPs (standard operating procedures) and service manuals.

Two broad kinds of work become possible. The first concerns records: Claude can look up and search tickets, equipment, parts and assemblies, and it can follow the relationships among them, for example to learn which parts make up an assembly and in what quantity. The second concerns documents: Claude can open the company's SOPs and read the exact pages of service manuals and source documents, page images included, and it can run a search for service knowledge that spans all of this material.

Motherboard's listing adds that any answer given through the connector can point to the specific record, SOP or document page behind it, together with a link back into Motherboard.